The comps-analysis skill, found in Anthropic's anthropics/financial-services repository, limits what Claude may hardcode in a comparable company analysis spreadsheet. Only raw input data, such as revenue, EBITDA and share price, may be typed in as fixed values. Each of those inputs must also carry a cell comment stating where the number came from.